**Q: Our claude.ai organization is HIPAA-ready. If signing in doesn't work for importing into Claude Desktop on 3P, can I just download the export file and load that?**

No, the file route isn't available either. Claude Desktop on third-party (3P) has two ways to import claude.ai chats and projects: signing in to claude.ai, or choosing a downloaded export file. Both need member data export, the workspace setting that lets members export their own history, and it can't be turned on in a HIPAA-ready organization.

You may still be able to import tasks and Code sessions already on your computer, in the wizard's second step, **Claude & Code**. That works only if your administrator hasn't set `allowedOrganizationUuids` under `claudeAiImport`, because that setting turns off importing earlier local sessions.